**Dashboard specification: monitoring file checks**

This dashboard covers the AI security server that Anthropic calls for Inference hooks in a Claude Enterprise organization. Its subject is file frames, the requests that file checks (beta) send for covered uploads.

**Panel 1: file frames received.** The title must say "frames". One file can arrive more than once, each time with its own `request_id` and verdict. A document attached in a chat or a project can produce two unlinked frames, and a repeat upload produces another.

**Panel 2: rejected file frames.** Count every rejection, including HTTP `413` responses. Each is a webhook failure, and under **Allow the request** the file proceeded uninspected. Alert on this panel: outside shadow mode the failures count toward the circuit breaker, and a trip stops prompt checks as well.

**Panel 3: label reads that didn't happen.** Chart frames whose `sensitivity_labels.type` is `not_checked`, split by `reason`:

| Series | Meaning |
| --- | --- |
| `time_limit` | The read outlasted the 1 second that Anthropic waits for labels. |
| `failed` | The read failed, Anthropic skipped it, or Anthropic couldn't rely on the answer. |
| `not_supported` | The upload route doesn't read labels. |
| `null` | No other reason fits. |

**Panel 4: reported types and sizes.** Show `media_type` and `size_bytes` with the caption "may not match the file". The caller can influence both, so this panel is for rough trends only.

**Excluded fields.** The dashboard reads from general-purpose logs, so `actor`, `file_name`, and `content` stay out of its feed, as each can hold personal data. `file_name` would also make a poor grouping key, because the caller can choose it and Anthropic can clean or shorten it.